**Design note: conventions for prompts on our Python MCP server**

Our Model Context Protocol (MCP) server exposes prompts, which are prepared instructions that clients request instead of composing their own. This note records how we write and check them.

**Definition.** Each prompt is a Python function decorated with `@mcp.prompt()`. The decorator receives a `name` and a `description`, and the function returns a list of messages that makes up the complete prompt. Our document formatting prompt is declared this way, above a function named `format_document`:

```python
@mcp.prompt(
    name="format",
    description="Rewrites the contents of the document in Markdown format."
)
```

**Descriptions.** We write the `description` for the people choosing a prompt. It has to be clear enough that a user understands what the prompt does. "Rewrites the contents of the document in Markdown format." meets that bar because it states both the action and the output format.

**Instruction text.** The body of a prompt gives detailed, specific instructions and avoids vague requests. The formatting prompt states its goal, identifies the document by id, and lists the elements to add: headers, bullet points and tables.

**Testing.** No prompt goes into a real application until it has been run in the MCP Inspector, a tool that shows the messages a prompt generates. There we verify that variables are interpolated correctly and that the message structure matches what we expect. One run isn't enough, because prompts should be tested thoroughly with different inputs. For the formatting prompt, that means trying several document ids, such as `report.pdf` and `outlook.pdf`, and reading the generated messages each time.